**We want a dashboard of which service tier our Claude API traffic ran on. I queried `anthropic.request.service_tier` in our OpenTelemetry data, and lots of spans don't have it. What am I missing?**

You're reading the request side. On the `anthropic.messages.create` span for a Messages API request, `anthropic.request.service_tier` only echoes the `service_tier` that the request specified, so the attribute is left off whenever the request doesn't set one. The tier that served the request is in `anthropic.response.service_tier`, whose value comes from the response's `usage.service_tier`. Build the dashboard on that response attribute. Both are strings. Spans that the API emits for requests in a Message Batch never carry `anthropic.request.service_tier`.